The sample data for `CMA_with_mongodb_atlas.ipynb`, the Claude Managed Agents notebook in Anthropic's claude-cookbooks repository that grounds a fraud-review agent in MongoDB Atlas retrieval, is divided into five lanes, or categories of transaction: clean approve, clear reject, structuring, high value and fraud ring. The split gives hybrid retrieval and the graph traversal each something genuine to surface. The transactions also include borderline cases, which the fraud-review agent should escalate rather than auto-decide.